**`created_at` and `created_by` in Get Chat Project Usage**

`created_at` and `created_by` describe a project's origin in responses from the Claude API's beta Get Chat Project Usage endpoint (Claude Enterprise plan, `read:analytics` scope). `created_at` is an RFC 3339 timestamp. `created_by` is a user object with `type: "user"`, a tagged `id` such as `user_...`, and `email_address`. Both fields are null if the project was deleted before attribution was recorded, and `created_by` is also null if the creator's account no longer exists.

```json
"created_at": "2019-12-27T18:11:19.117Z",
"created_by": { "id": "id", "email_address": "email_address", "type": "user" }
```